After Anthropic confirms that an organization is eligible, its Organization Admin opens the Programs page in the Claude Console and accepts terms for Enterprise Frontier Safeguards (EFS), the beta Zero Data Retention offering. That same acceptance on Claude Platform also brings Enterprise Data Controls, the options for a customer-managed key or for turning off Anthropic Human Review on Anthropic-managed storage. Both arrive together because they share the EFS and Enterprise Data Controls terms. One limit applies: an organization that processes protected health information (PHI) doesn't gain EFS access by accepting.